**An `rvn_` file showed up next to our Safety Cases. What is it, and should I re-read it for updates?**

That is a Safety Notice. In Enterprise Frontier Safeguards (beta), it's a message from Anthropic about one or more of your Safety Cases (requests to investigate a set of messages), or about your organization as a whole. On Amazon S3 it sits at `review-notices/<id>.json` in your Case bucket, and on Google Cloud Storage that path is inside a folder named after your organization ID.

One read is enough, because Anthropic never changes a Safety Notice file. The bucket can be incomplete, though: not every Safety Notice is written as a file. The Safety Cases API lists all of them.